**Q: Test setup keeps dying at the IAM roles for our EFS bucket. I've rewritten the trust policy twice. Where else should I look?**

Look one level up, at your AWS organization. For customer-owned storage in Enterprise Frontier Safeguards (EFS, beta), Anthropic assumes your IAM roles from its AWS account `804820989669`. If your organization has a resource control policy (RCP) that denies AWS STS actions to principals outside the organization, AWS refuses those requests whatever the trust policies say, so further edits to the roles won't help.

Ask the team that manages your organization's policies whether such an RCP exists. If it does, **Test setup** in the Claude Console continues to fail at the IAM roles until the policy has an exception for Anthropic's account.